**I heard version 1 of the `anthropic` Python library swapped its HTTP library. Do I have to rewrite how I set timeouts and retries?**

Probably not. The `anthropic` Python SDK 1.x moved from `httpx` to `httpx2`, a maintained fork that is API-compatible, with the same classes and the same behaviour. The switch affects only `httpx` objects that cross the SDK boundary, meaning objects you hand to the SDK or get back from it.

Plain values work as they did in 0.x:

```python
from anthropic import Anthropic

client = Anthropic(timeout=30.0, max_retries=3)
```

An edit becomes necessary when you pass an object such as `httpx.Timeout(60.0, connect=5.0)`, which must now come from `httpx2`. It is also needed when an `isinstance` check or annotation names `httpx.Response` for a response the SDK returned.